Spreading lessons about AI across a large organization needs a method that scales, and ideally one whose output agents can also read. Andy Fang of DoorDash told Claude Code creator Boris Cherny on Office Hours that one practice does both, with agent readability arriving as a byproduct. His recommendation to engineering leaders was to encourage people to write their learnings down and share those written artifacts.